`--add` and `--update` are the two arguments of `/ip-legal:portfolio` (ip-legal plugin, Anthropic's claude-for-legal repository) that enter and change assets. `--add` goes through a new asset interactively, covering type, jurisdiction, number, dates, owner and business owner, and captures a custom rule when the jurisdiction isn't built in. `--update` records a maintenance filing or fee payment, syncs with the IP management system, or changes an asset's status. Before any deadline is set to `filed`, the skill tells Claude to enforce the consequential-action gate, the plugin's requirement of explicit confirmation.

```
/ip-legal:portfolio --update
```